**Test cases for a budget handler in a Managed Agents client**

A client for Claude Managed Agents with dynamic workflows (beta, header `managed-agents-2026-04-01`) has to react when a session runs out of budget. A workflow run is one background execution of a program the agent wrote to coordinate many agents, each working in a session thread. These cases describe the platform behavior a handler should be tested against.

| # | Setup | Expected behavior |
| --- | --- | --- |
| 1 | Three runs are open and their model requests bring the session to its budget | All three runs pause, because runs draw on their session's budget |
| 2 | As in case 1, with no tool call waiting | The session reports `idle` with `budget_reached` |
| 3 | As in case 1, with a tool call waiting | The session reports `idle` with `requires_action` |
| 4 | Twelve threads are mid-request at the budget | Each finishes its request, so usage can exceed the budget by one request per working thread |
| 5 | The client raises or removes the budget | The runs that the budget paused resume |
| 6 | As in case 5, but an interrupt also paused a run | That run doesn't resume from the budget change |
| 7 | Session usage includes a model with no list price | Raising the budget doesn't resume the runs, and removing it does |
| 8 | A run stays paused past its lifetime | It can end with `timeout_error` while paused |

Case 3 catches handlers that look only for `budget_reached`. In case 8, don't assert a deadline read from events. The lifetime is 24 hours by default or a value the agent sets, and no event reports that value.